Keeping cached messages valid while changing effort requires leaving the request's top-level `effort` alone, because editing it invalidates the Claude API messages cache. The change instead rides inside `messages`, in a `role: "system"` entry whose `content` is `[]` and whose `output_config` holds the `effort` value. Platforms vary, and the supported models are Claude Opus 5, 5.5 and 5.6, Claude Sonnet 5.5 and 5.6, Claude Fable 5.1 and 5.2, Claude Mythos 5.1 and 5.2, and Claude Haiku 5.5 with thinking on. The feature is per-message effort, beta `mid-conversation-output-config-2026-07-01`.